Once Claude begins reading and writing your data under a key that you manage, the key has left its starting point for good. It can't be taken off or exchanged for another one. In the lifecycle of customer-managed encryption keys (CMEK), the starting point is called Not attached, the step that leaves it is attaching, and the working state that follows is called In use. The lifecycle has no path from In use back to Not attached.